Saving a separate compaction size for each model with a command is behavior that depends on the Claude Code version. It began with v2.1.288, where `/autocompact` records the auto-compact window under the current model in `modelSettings`. On an older release, running something like `/autocompact 500k` produced one shared window for all models, kept in the top-level `autoCompactWindow` key.